**My script counts removed agent deployments by looking for the deleted event. I assumed archived ones would show up under that too. Right?**

No, the two actions have their own types. The Claude API's compliance activity feed (`GET /v1/compliance/activities`) uses `platform_agent_deployment_archived` when an agent deployment is archived on the API platform, and `platform_agent_deployment_deleted` when one is deleted from the API platform. A script matching only the deleted type will skip the archive events, so match both strings if you want both kinds. The corresponding response objects are `PlatformAgentDeploymentArchived` and `PlatformAgentDeploymentDeleted`, and either one names the deployment in a required `deployment_id` string like "depl_01HX...".